**Q: We got `thinking: {type: "between_tools"}` working on Claude Sonnet 5.5, so I figured I'd make it the default for all our Claude models. Any catch?**

Yes, it will break everywhere else. `between_tools`, the setting that turns thinking off on Claude Sonnet 5.5, is accepted by that model alone. Any other model, Claude Sonnet 5.6 included, answers it with a 400 on the Claude API. Even on Sonnet 5.5 it is valid only when effort is `high` or lower, so pairing it with `xhigh` or `max` also yields a 400. Attach it only to Sonnet 5.5 requests within that effort range, and omit the `thinking` parameter in the other cases.